# A proxy refuses large Claude trace requests

Suppose a proxy between your traces and your observability platform turns away large requests after you enable Full content, the Claude API OpenTelemetry mode that adds prompts and responses to spans. Many platforms and proxies cap requests at 1 MB, and the default of 0.75 MB of content per span stays below that. When rejections happen anyway, at the proxy or at the platform itself, the recommended change is to reduce the content limit.